Hannah, a data analyst, saved her routine for cleaning survey exports so that Claude would apply it unprompted. The routine is listed as available, but whenever she asks Claude to tidy an export, Claude does the work without it.

When a Claude Code skill appears in `/skills` but Claude never invokes it, there are two usual causes. The first is this line in the skill's frontmatter, the settings block of its `SKILL.md` file:

```yaml
disable-model-invocation: true
```

The second is a description that does not match how the request is phrased.

Hannah should run `/skills` and check the badge beside the skill. A "user-only" label means Claude will not trigger that skill on its own. If there is no such label, she should compare the skill's description with the words that she uses in her requests.